**Q: Claude showed "Unexpected error while invoking tool" plus my tool's name. I figure the connector dropped its connection, but I can't find an `ofid_` ID anywhere. Where is it?**

No such ID exists for this error, because the connection didn't fail. The message appears when your connector shows as connected and signed in, but one of its tool calls goes wrong. Claude's call reached your MCP server, and the server returned an error result for it. A failed tool call isn't a connection failure, so no `ofid_` reference ID is attached. The name after the message tells you which tool failed, and your server's logs for that tool's handler are worth checking.